# Design note: how Claude for M365 filters outgoing diagnostics

The Claude for M365 add-in treats its diagnostic channels differently. Two filtering methods are in use, and one path has no allowlist filter.

| Channel | Method | Effect |
| - | - | - |
| Traces and logs to Anthropic | Allowlist | Any field not on the list is removed |
| Metrics to Anthropic | Removal list | Listed fields, including file names and connector names, are removed |
| Sentry error reports, Claude account sign-in | Removal by field name | Error text, a failed tool's input, and file, skill, and connector names are removed from known fields |
| Custom collector set in the claude.ai admin console, the manifest, Entra ID claims, or by a bootstrap endpoint | Allowlist skipped by design | Prompt content and tool inputs and outputs are delivered |

An allowlist keeps only the fields it names. For that reason, the traces and logs that reach Anthropic contain no conversation text, document contents, file names, or names of connectors and connector tools.

Removal by name works the opposite way and acts only on the fields it knows. For Sentry reports from users signed in with a Claude account, this has a stated limit: text of these kinds is not removed when it sits in a field the filter does not name. Until November 2026, those reports also included the text of the error and the names of files, skills, and connectors, and this could include conversation and document content.

The unfiltered path concerns an OpenTelemetry collector that the organization configures itself in one of the four places in the last row. An administrator who sets a collector there should expect it to hold prompts and the data passed to and returned by tools.